Zero data retention eligible, restricted for Covered Models, and ineligible for HIPAA: these terms for threshold compaction are tied to a specific endpoint of the Claude API. Threshold compaction, currently in beta, is the automatic form of compaction, which swaps older conversation content for a concise summary once enough input tokens accumulate. Exactly one applicable endpoint is named for those terms, and it is `/v1/messages` used with `context_management`.